# Decision Guide: Instruction Files and Other Built-In Claude Code Mod Behaviour

Claude Code includes built-in mods, plugins whose behaviour lives in a hooks module. The `agents-md` mod decides how `AGENTS.md` serves as project instructions, and it does so through one option with four values.

- **You want `AGENTS.md` read only as a fallback.** Keep the default, `claude-md-or-agents-md`, which loads it where the project has no `CLAUDE.md` of its own.
- **You want both files.** Choose `claude-md-and-agents-md`, which loads `AGENTS.md` beside `CLAUDE.md`.
- **Only the organization's instructions should apply.** Choose `managed-only`, which drops the project's and the person's instruction files and keeps the organization's.
- **You want `CLAUDE.md` alone.** Choose `claude-md`, which uses it as the engine reads it.

Whenever `AGENTS.md` is loaded, its placement and framing are exactly those the engine gives `CLAUDE.md`, and nested copies are loaded on a `Read`.

Two other built-in mods explain behaviour you may notice in a session.

If a chart appears under an MCP result, the `easel` mod draws charts in the transcript. It adds them automatically under MCP results that are metrics over time, and it also gives Claude a chart tool.

If a call holding an email address is refused without any prompt, consider the `privacy` mod. It refuses a shell, file, web fetch or MCP call in which the signed-in account's email address, or git's, stands beside a word that declares who is calling, so that the address does not go out as a client's identity. The same mod refuses a `user`-tier plugin's own `$.session.identity()`.